If a Claude Enterprise member belongs to a group with a custom role attached but that role's capabilities aren't applying, check the member's own role. People who hold the User, Admin, or Owner role draw their permissions straight from it rather than from custom roles. For the capabilities of a custom role to govern a member, that member's role has to be changed to "Custom."